A plain "Connect Claude" link on a settings page is unsafe, since the browser may have been tricked into the wrong account, perhaps through a sign-in link sent by email. Once Claude is linked to that account, the user's subsequent sign-ins land there. Begin from a `POST` form instead. Print the account's verified email address on it, block other sites from showing it in a frame, and guard it against cross-site request forgery with a session-tied token. Sign in with Claude (beta) requires this whenever a logged-in user adds Claude.